A budget of $10 USD per million input tokens and $50 USD per million output tokens matches Claude Opus 5 in fast mode (`speed: "fast"`), and it needs raising after a migration to the newer models. Plan for $16 USD per million input tokens and $80 USD per million output tokens, the fast mode price of Claude Fable 5.2 and, on the Claude API, of Claude Mythos 5.2 as well.